One prefix such as `https://tools.example.com`, written with no path, puts every path on that scheme, host and port under a single OAuth authorization server in self-hosted Claude Managed Agents. Adding a path narrows it by whole segments, so `https://tools.example.com/crm` doesn't match `https://tools.example.com/crm2`. These MCP server prefixes go in the required `urls` field of an `agent_identity.wag.authorization_servers` entry, the configuration for workload authorization grants. Beside it sits the equally required `issuer`, copied exactly from the authorization server's metadata.